**The `"thinking.type.enabled" is not supported for this model` error**

This message arrives with a 400 `invalid_request_error` when `thinking: {"type": "enabled"}`, the extended thinking setting, is sent to Claude 4.7 or any later model:

```text
"thinking.type.enabled" is not supported for this model. Use "thinking.type.adaptive" and "output_config.effort" to control thinking behavior.
```

Those models don't support extended thinking in the Claude API. The message itself lists the two replacement controls: the adaptive thinking type and the effort setting.